**Opening a just-dispatched session in agent view (Claude Code v2.1.246)**

Agent view, the research-preview screen that `claude agents` opens for managing background sessions, changed how it opens brand-new sessions in Claude Code v2.1.246. When a user opened a session they had just dispatched while its worker process was still starting, for example by pressing `Enter` on its row, Claude Code began waiting for the process and then attaching to the conversation. Earlier versions could stop the session instead and report `Session <id> was stopped while the respawn was in flight`.